**Five mistakes in handling a leak on a research preview MCP tunnel**

The errors below concern Claude Enterprise tunnels whose page in claude.ai shows a **Beta token** or the banner "Use connect tokens for this tunnel."

**Stopping at the first matching case.** There are three cases: the Beta token; a Tunnels API key, cluster, host or Owner's account; and anything else. One incident can match more than one, and each match has to be followed.

**Handling the key case before the compromise.** When a host and a Tunnels API key could both be exposed, an Owner revokes the active keys, the team follows the procedure for a compromised MCP tunnel (which contains the check of each tunnel), and the exposed-key case comes after that. A cluster or an Owner's account is treated like the host.

**Picking the wrong procedure for other exposures.** Suppose a setup token, which lets its holder add or revoke a certificate authority, is the exposed item. It falls under "anything else." The team first asks whether a compromise case applies. If so, the compromise procedure is the one to follow; if not, the standard steps for a leaked token are.

**Revoking a suspicious certificate on an older release.** If the tunnel that needs checking runs a release before 3.0.0, the check is requested from the Anthropic account team, and no certificate is revoked before it.

**Assuming a revoke ends failed requests at once.** A connect token is what a cluster or host uses to connect to the tunnel. After its revoke, connections that were already open last up to about 5 minutes, or up to 1 hour during an outage of Anthropic's token check. In that interval the holder can still take your requests, which can fail, though the token alone doesn't allow reading them.